Two RBAC Groups in a Claude Enterprise organization can both be called "Engineering". Renaming a group through the Claude API's beta Update RBAC Group endpoint doesn't require the new value to be unique, and the request picks out its target group by the `rbac_group_id` in the path. The duplication is possible because uniqueness is not enforced on the `name` parameter.